**Where can I see when my Claude credits run out of time?**

*New here! I topped up some usage credits on my Claude subscription and I'm worried I'll forget about them and lose them. Is there a date listed somewhere, or a reminder?*

There are both. Open Settings in your Claude account and go to the Usage page, which lists the expiration dates for the usage credits you've purchased on your Pro, Max, or Ultra plan. Anthropic also sends you an email before purchased credits expire. This matters for credits bought on or after December 7, 2026, which generally expire 12 months after purchase, with dates that can differ in certain jurisdictions. Credits bought before that date have no expiration.